**Our company runs everything on Outlook and Teams. Do I use the Google Calendar connector to get Claude to see my meetings?**

No. For an organization whose calendars are in Outlook or Teams, the Claude connector to use is Microsoft 365.

The Google Calendar connector works through a Google sign-in: you authenticate with your Google account, and Claude accesses only data from the Google account you connected. It fits people whose meetings live in Google Calendar. Since yours are in Outlook and Teams, set up Claude's Microsoft 365 connector instead.